**Q: Any way to validate my values and see the manifests for the Claude Managed Agents sandbox chart without applying anything?**

Use `helm template`. It runs the same settings checks that the `cma-sandboxes` chart applies at install and prints the rendered objects, all without touching the cluster:

```sh
helm template cma oci://us-docker.pkg.dev/anthropic-public-registry/sandboxes/charts/cma-sandboxes --version <version> --namespace cma -f cma-values.yaml
```

Here `<version>` is the release's version and `cma-values.yaml` is your settings file. With `platform: gke`, the command writes the template and the warm pool at the Agent Sandbox API version `v1alpha1`. If your GKE cluster serves `v1beta1`, add this flag:

```sh
--api-versions extensions.agents.x-k8s.io/v1beta1
```